Three months after setting a budget in PocketSmith, Leon, an apprentice electrician, can't tell whether he is keeping to it. He also suspects some charges repeat every month without his noticing.

The PocketSmith Complete Access connector, listed in the Claude marketplace, lets him ask Claude about his live PocketSmith data in plain language. For budgeting, the listing says a user can review budget performance, analyze spending trends across periods and find recurring expenses. It also gives access to monthly reviews and financial health snapshots.

Leon can ask how his budget is performing, then ask for this month's spending trend against earlier months. For the repeating charges, he asks for his recurring expenses; the connector lists a tool named `find_recurring_expenses`. A broader check is covered by the financial health snapshot, with a tool listed as `financial_health_snapshot`.